Because prompt injection (hostile content that tries to take over an agent's behavior) is a real threat, sandboxing an agent or giving it armor is essential. That lesson appears in Anthropic's July 22, 2026 account of how Outtake built a cyber investigator that interacts directly with malicious login pages. The threat also influenced model selection: without specifying a model version, the account says strength against prompt injection was part of the reason Outtake's team picked Claude for its Recon Agent.